Agent Skills are available on every Claude model. The feature consists of modular capabilities, each packaging instructions, metadata and optional resources such as scripts and templates, which Claude uses automatically when they are relevant. Availability conditions concern the platform: on Microsoft Foundry, for example, Skills work only on Hosted on Anthropic deployments, and there too all models are covered.